**Q: What worries me about the Ralph Loop plugin is handing it a task that turns out to be impossible. How do I keep it from spinning forever?**

The README for the Ralph Loop plugin for Claude Code recommends what it calls an escape hatch, in two parts. First, always set `--max-iterations`, which stops the loop after a given number of iterations, as a safety net against infinite loops on impossible tasks. Second, tell the agent in the prompt what to do if it gets stuck. The README's example uses a limit of 20 and fallback instructions that apply after 15 iterations:

```bash
/ralph-loop "Try to implement feature X" --max-iterations 20

# In your prompt, include what to do if stuck:
# "After 15 iterations, if not complete:
#  - Document what's blocking progress
#  - List what was attempted
#  - Suggest alternative approaches"
```